**Asking Claude for the top three documents**

"Return the 3 most relevant docs, in order of decreasing relevance." is the kind of closing line that tells Claude how many search results to pick and how to sort them. Above it sit the candidates and the question, each marked with tags:

```
<user_question>
What happened with INC-2023-Q4-011?
</user_question>

Here are documents that may be relevant:
<documents>
<document>Section 10...</document>
<document>Section 2...</document>
</documents>
```

The first line reads "You are tasked with finding the documents most relevant to a user's question." Together these parts form the typical re-ranking prompt in Claude Academy's "Claude with Amazon Bedrock" course.